**Is the Claude sign-in button a widget whose image comes from Anthropic's servers?**

No. The Claude button for Claude Platform OAuth (a Beta Service, subject to change and possibly unsuitable for production) is an ordinary `<a class="claude-button">` element that you place at the spot where the button appears. The logo is inline SVG inside that element:

```html
<a class="claude-button" href="/auth/claude">
  <svg xmlns="http://www.w3.org/2000/svg" viewBox="0 0 24 24" width="20" height="20" aria-hidden="true">
    <!-- logo path, fill #D97757 -->
  </svg>
  Sign in with Claude
</a>
```

Because the element carries its own logo, it needs no Anthropic host in your Content Security Policy. The form variant is a separate case: if you use a `<button type="submit">` inside a form and your policy has a `form-action` directive, add `https://auth.claude.com` to that directive.